# Customizing the Claude Customer Support Agent Quickstart

The Claude Customer Support Agent is a chat interface in the anthropics/claude-quickstarts GitHub repository, powered by Claude and using Amazon Bedrock Knowledge Bases for retrieval. Its interface is built on shadcn/ui components, and it can be changed at three levels: components, colors and overall layout.

At the component level, the UI components live in the `components/ui` directory and can be modified there. Layout and functionality are changed in the individual component files, and the theme is adjusted in `app/globals.css`.

Theme colors and styles have their own file, `styles/themes.js`. It exports a `themes` object in which a theme, such as `neutral`, holds one color set for `light` mode and another for `dark` mode:

```javascript
// styles/themes.js
export const themes = {
  neutral: {
    light: {
      // Light mode colors for neutral theme
    },
    dark: {
      // Dark mode colors for neutral theme
    }
  },
  // Add more themes here
};
```

Adjusting the color values in this file modifies an existing theme or adds a new one.

The third level decides which panels appear at all. A `config.ts` file holds two booleans, `includeLeftSidebar` and `includeRightSidebar`. The first is true only when the environment variable `NEXT_PUBLIC_INCLUDE_LEFT_SIDEBAR` equals the string "true", and the second only when `NEXT_PUBLIC_INCLUDE_RIGHT_SIDEBAR` does.

Scripts in `package.json` set the appropriate variables before running or building the app. The pair `npm run dev:left` and `npm run build:left` includes only the left sidebar, `npm run dev:right` and `npm run build:right` only the right one, and `npm run dev:chat` and `npm run build:chat` just the chat area with no sidebars.